**Bounding a pagination loop over Claude usage data**

A script that pages through Anthropic's Admin API usage report (`usage_report/messages`) needs clear exits. The Claude Cookbook's Python pattern ends when a page has no `data`, when `has_more` is false, when `next_page` is missing, or when a request raises an error. On each pass it copies the base parameters, sets `page` to the last `next_page` value if there is one, and adds the buckets in `response["data"]` to a list. A hard ceiling sits on top: the condition `while page_count < max_pages`. That `max_pages` cap defaults to 10 in the function `fetch_all_usage_data` and is 20 in the CSV export.